**Q: My hardest prompts make Claude think for ages, and some of those API calls time out. Is that expected, and what should I do?**

It is expected. Response times on the Claude API are longer when Claude thinks. The figure to watch is about 32,000 tokens of thinking: a request that goes beyond that can hit timeouts and connection limits.

Send requests of that size through batch processing. If you don't need that much reasoning for a task, you can also lower effort at `output_config.effort`, which scales down the whole response, thinking included, and reduces latency. For jobs where you do want more than roughly 32,000 tokens of thinking, batch processing is the route to use.